A support ticket arrives at a company that makes an HR analytics tool on the Claude API. A customer's admin opened the link to apply to Anthropic for zero data retention (ZDR), looked around the portal, and reports that he doesn't know which form to fill in. The one he sees has a different name, so he assumes it's the wrong one.

On Claude Platform, end customers (a vendor's customers who apply to Anthropic directly) fill in the Enterprise Frontier Safeguards application, even if they need only ZDR. It's under **Programs** in the Verification Portal at portal.anthropic.com. The support engineer can reply with that location and the application's name, and can add the same note to the message that goes out with each enrollment link.